Agent Skills on Claude Platform are reusable packages that hold instructions, metadata and optional scripts. Claude uses a skill automatically when it is relevant to the task. There are two kinds: Custom Skills, which you write yourself and upload to your workspace, and pre-built Agent Skills, which Anthropic provides for PowerPoint, Excel, Word and PDF files.